An account manager, Kwame, has a renewal call in twenty minutes and wants to know who the customer is, what they have written in about, and what is still unresolved. The Customer 360 skill in the Intercom plugin for Claude Code gathers this for him. It builds a full customer profile by aggregating contact info, conversation history, key themes and outstanding items into a single view. Kwame invokes it with `/intercom:customer-360` followed by the customer's email address. The plugin listing's sample looks like this:

```
/intercom:customer-360 jane@example.com
```

He swaps in his customer's address in place of jane@example.com and gets one profile to read before the call, drawn from the connected Intercom workspace.